**How to let users invoke Agent Skills directly**

An agent that supports Agent Skills usually lets the model decide when a skill is relevant. Users should have their own route as well, so that a person who already knows which skill they want does not have to wait for the model to choose it. This is called user-explicit activation, and it is built into the harness, the agent software that sits between the user and the model.

1. **Choose a syntax.** The most common pattern is a slash command or a mention, written `/skill-name` or `$skill-name`. The exact form is your decision as the implementer.

2. **Intercept the input.** When a user types something like `/pdf-processing`, the harness catches it, looks up the matching skill and injects the skill's content into the conversation. The model receives the instructions without performing any activation action of its own.

3. **Help users find the skills.** An autocomplete widget that lists available skills while the user types can make the feature discoverable.

4. **Consider tracking what is already loaded.** With two routes into a skill, a user might invoke one that the model activated earlier in the same session, or the reverse. If the harness keeps a record of the skills activated in the current session, it can skip the injection when the requested skill is already in context. That keeps the same instructions from appearing several times in one conversation.